**Claude Opus 5.6 and ZDR eligibility: which date counts?**

*My understanding is that eligibility is settled the first time we serve a customer with ZDR. Anything different for Opus 5.6?*

Yes, there's a date attached. For Claude Opus 5.6, an end customer (a customer of yours) has to be eligible for zero data retention (ZDR) at the point when you first serve them with ZDR on or after February 1, 2027. The general Claude Platform rule is the one you describe: a customer who was eligible when first served with ZDR stays eligible even after leaving Anthropic's eligibility list, unless Anthropic says otherwise. For Claude Opus 5.6, look at the first ZDR service on or after February 1, 2027.